**Piped input in Claude Code's interactive mode**

Piped input in interactive mode was deprecated in Claude Code 1.0.113, released on September 13, 2025. Piped input means data passed to a program through a shell pipe from another command. The deprecation was stated specifically for interactive mode, so it concerned the combination of piping input into Claude Code and running it interactively.